**How can Claude structured outputs return a tree?**

*I need nested categories of unknown depth. A node that references itself seems like the obvious schema.*

Recursive schemas aren't supported in Claude structured outputs. Recursion through `$defs` or `definitions` gets a 400 error. A root reference (`"$ref": "#"`) outside those keywords is accepted by the API, yet recursion remains unsupported there too.

Flatten the tree into an array in which every item names its parent, then rebuild the hierarchy in code:

```json
{
  "type": "array",
  "items": {
    "type": "object",
    "properties": {
      "name": { "type": "string" },
      "parent": { "type": ["string", "null"] }
    },
    "required": ["name", "parent"],
    "additionalProperties": false
  }
}
```

Here a `null` parent marks a root category. Some rules differ on Claude 5.5 and earlier models.